**Separating reasoning from the answer in TypeScript**

To show Claude Opus 5.6's thinking apart from its reply, an application requests adaptive thinking with summarized display and sorts the returned content blocks by type. With the Claude API TypeScript SDK, a block of type `"text"` carries the answer in `block.text`, while one of type `"thinking"` carries the thinking in `block.thinking`.

```typescript
const messages: Anthropic.MessageParam[] = [
  { role: "user", content: "What is 27 * 453?" },
];
const response = await client.messages.create({
  model: "claude-opus-5-6",
  max_tokens: 16000,
  thinking: { type: "adaptive", display: "summarized" },
  output_config: { effort: "high" },
  messages,
});

for (const block of response.content) {
  if (block.type === "text") console.log(block.text);
  else if (block.type === "thinking") console.log(block.thinking);
}
```